**Workers (subagents) and `subagents.predefined_agents`**

A worker in a Claude Managed Agents (beta) multiagent team, which the docs call a subagent, is an ordinary agent: a model, a toolset and a system prompt. It becomes available for delegation when it is listed in `subagents.predefined_agents` inside the `multiagent` block of the orchestrator, the agent that hands out tasks. In the Python SDK, with `worker` holding an agent already created by `client.beta.agents.create`:

```python
multiagent={
    "type": "multiagent_20261001",
    "subagents": {
        "type": "enabled",
        "predefined_agents": [{"type": "agent", "id": worker.id}],
    },
}
```